**Before rebuilding the device of a Claude for M365 user**

When a machine is scheduled for a rebuild, an admin can first capture what its user has in the Claude Office add-ins: the chat history, the skills, the connector registrations and the settings. The resulting copy is read-only. For deployments on third-party platforms, the `claude-for-msft-365-install` plugin provides this as the slash command `/claude-for-msft-365-install:export-data`.